Two lists of URLs appear in the manifest of the Allotrope Simple Model (ASM) structure illustrated by the instrument-data-to-allotrope skill in Anthropic's bio-research plugin. One is `vocabulary`, shown with the entry `http://purl.allotrope.org/voc/afo/REC/2023/09/`. The other is `contexts`, shown with `http://purl.allotrope.org/json-ld/afo-context-REC-2023-09.jsonld`. Both sit inside the top-level JSON key named `$asm.manifest`, next to the key that holds the measurement data. ASM is a JSON-based standard for laboratory instrument data.